**How to tell that no run ever started**

An agent in Claude Managed Agents (beta) may try to start a workflow run, an execution of its multi-agent program, without one being created. The sign is a `workflow_run.error` whose run ID is empty: `null`, which Java shows as `Optional.empty()`, Ruby as `nil`, Go as `""`, and Python and Rust as `None`. Every other `workflow_run.*` event carries a real ID of the form `wrun_…`. Check `workflowRunId` in Java, `workflowRunID` in PHP, `WorkflowRunID` in C# or Go, and `workflow_run_id` elsewhere.